**Q: What's the settings block at the top of a Claude Code slash command file, and what goes in it?**

That block is YAML frontmatter: lines of `field: value` placed between two `---` lines, followed by the Markdown prompt body. The example commands in the plugin-dev plugin's command-development skill (anthropics/claude-plugins-official) use four fields: `description`, `allowed-tools`, `model` and `argument-hint`. The `/security-review` example starts like this:

```markdown
---
description: Review code for security vulnerabilities
allowed-tools: Read, Grep
model: sonnet
---

Perform comprehensive security review checking for:
```

The examples mix the fields differently. `/git-status` has `description` and `allowed-tools`, `/document` has `description` and `argument-hint`, and `/deploy` has `description`, `argument-hint` and `allowed-tools`.